Tomasz advises families who hold both public and private investments. He wants to examine their portfolio data and also consult model portfolios while he forms his advice. Two connectors in Anthropic's Claude for Financial Advisors apply; a connector lets Claude access a provider that advisors rely on. The Addepar connector brings investment intelligence into Claude and gives advisors governed access to portfolio data, analytics and workflows across public and private markets. The BlackRock connector brings BlackRock's portfolio construction expertise, model portfolios and institutional analytics into Claude through Advisor Center, so advisors can deliver holistic advice across public and private markets. Tomasz would turn to Addepar for the portfolio data and analytics, and to BlackRock's Advisor Center for model portfolios and portfolio construction expertise.